A goal certified during the rounds of a math-proof siege run can still fail the last check on the drafted proof. The skill allows one recovery, never more. The first verify files are kept under r3_verify.first names, and steps (g) select, (h) commit wave and (i) finalize are repeated the way the FULL tail does them. On this second pass, finalize is carried through to its end regardless of how the judge's reply opens. What triggers it all in `/math-proof:siege` is the short tail's first finalize reply beginning "MAIN CLAIM: NOT PROVED", which is checked before the stand-alone grep check.